**Worked example: two names for a revenue line**

Suppose the Pitch Agent, a plugin in Anthropic's financial-services repository, is filling a financial summary slide with its pitch-deck skill. The template has a row labeled "Revenue", and the company's documents report a line called "Net Revenue". The skill's Content Mapping Reference prescribes a four-step process for a template whose wording differs from that of the supporting data.

The process begins by naming both terms: "Revenue" on the template side and "Net Revenue" on the data side. Next comes a check that the two labels describe the same concept. The reference singles out this pair, along with EBITDA versus Adjusted EBITDA, as metric definitions that must match the underlying documents on a financial summary slide. Once the concepts are confirmed to be the same, the slide keeps the template's word, so the row still reads "Revenue". Finally, a footnote is added if the difference in wording needs clarifying.

The template's label wins because of how the reference frames its own role. It says its descriptions of slide types are common patterns and not requirements, and that the aim is to fill in the deck as it was designed rather than to redesign it. Its example column headers for this kind of slide run Metric, FY[Year-2], FY[Year-1], FY[Year]A, FY[Year+1]E and FY[Year+2]E, and they are one such pattern.

According to the repository's README, the agents draft analyst work product for review by a qualified professional, and every output is staged for human sign-off.